**I've been looping over the deltas and joining them by hand to get the full reply text. Does the Anthropic Ruby SDK have a shortcut?**

Yes: `MessageStream#accumulated_text`. On the `MessageStream` returned by `client.messages.stream`, this method blocks until the stream has been read to completion and then returns all `text` content blocks concatenated together. You can drop the manual joining. Below, `anthropic` is the client:

```ruby
stream = anthropic.messages.stream(
  max_tokens: 1024,
  messages: [{role: :user, content: "Say hello there!"}],
  model: :"claude-sonnet-5-6"
)

puts(stream.accumulated_text)
```

Because it blocks, nothing prints until the response is complete. For piece-by-piece output, iterate over `stream.text`. When you need the whole `Message` object and not only its `text` blocks, call `stream.accumulated_message`.